Copying a token out of terminal output by mouse has become a daily chore for the developer of a vineyard's harvest-planning assistant. She needs the bare JWT-SVID, the identity token that SPIRE issues, to check it against her Workload Identity Federation rule for the Claude API.

Asking SPIRE Agent for JSON removes the manual step:

```bash
spire-agent api fetch jwt \
  -audience https://api.anthropic.com \
  -socketPath /run/spire/sockets/agent.sock \
  -output json \
 | jq -r '.[0].svids[0].svid'
```

With `-output json`, the command returns an array of two elements, the SVID response followed by the bundle response. The `jq` filter therefore reads element `0`.

Some SPIRE versions have no `-output` flag and print a labeled block. On those, drop the flag and pick out the token line with `awk`:

```bash
spire-agent api fetch jwt \
  -audience https://api.anthropic.com \
  -socketPath /run/spire/sockets/agent.sock \
 | awk '/^[[:space:]]*eyJ/{print $1; exit}'
```